**I experimented with prompt caching on the Claude API in 2024 and heard it got simpler soon after. What changed, and what savings were advertised?**

The simplification came on January 15, 2025. From then on, when you set a cache breakpoint, the API automatically read from your longest previously cached prefix, meaning the longest opening stretch of the prompt already in the cache. You still had to set a breakpoint for this to apply.

On December 17, 2024, Anthropic described prompt caching as reducing costs by up to 90 percent and latency by up to 80 percent by caching and reusing prompt content. Both are upper bounds. The price of a cache read differs by model, so check the rate for the model you use.